**Recognizing a Skill object by its values**

A JSON body with `"type": "skill"` at the top level, a `source` of `{"type": "custom"}`, and an ID like `skill_01JAbcdefghijklmnopqrstuvw` matches the example Skill object of the Claude API. Its creation and update times appear as strings such as `2024-10-30T23:58:27.427722Z` under `created_at` and `updated_at`. The ID is illustrative, since ID format and length may change over time. These values come from the sample 200 response of Get Skill, `GET /v1/skills/{skill_id}`.